Savings were smaller than a dishwasher maker's developer expected. His job asks Claude hundreds of help-center questions about one long manual through the Message Batches API (asynchronous bulk processing), with the manual marked for reuse, yet only some requests reused it.

Prompt caching, which reuses a shared prompt prefix marked with `cache_control`, does work in batches, and its discount can stack with the batch discount. Cache hits are best-effort, however, because batch requests can run concurrently and in any order. Typical hit rates range from 30 percent to 98 percent, depending on traffic patterns.

Hits become likelier when every request has identical `cache_control` blocks, shares as much cached content as possible, and arrives in a steady stream so entries don't expire after their 5-minute lifetime. In the Python SDK:

```python
import anthropic
from anthropic.types.message_create_params import MessageCreateParamsNonStreaming
from anthropic.types.messages.batch_create_params import Request

client = anthropic.Anthropic()

questions = {
    "q-drain": "Why won't the dishwasher drain?",
    "q-filter": "How do I clean the filter?",
}

message_batch = client.messages.batches.create(
    requests=[
        Request(
            custom_id=qid,
            params=MessageCreateParamsNonStreaming(
                model="claude-opus-5-6",
                max_tokens=1024,
                system=[
                    {
                        "type": "text",
                        "text": "<the full dishwasher manual>",
                        "cache_control": {"type": "ephemeral"},
                    },
                ],
                messages=[{"role": "user", "content": question}],
            ),
        )
        for qid, question in questions.items()
    ]
)
```